Gross margin is the right single profitability metric for a sales audience, according to the S&P Global plugin's Sales/BD (business development) tear sheet reference, which prefers it to both EBITDA and net income. The reference gives two reasons. The measure is intuitive, glossed as "how much they keep after direct costs", and it signals business health without requiring the reader to have finance literacy. It appears as a percentage row in the tear sheet's Financial Snapshot table.